Kenji's laptop session, his office desktop session and a cloud session have been replying to one another about an API migration. After many rounds, the replies stop being delivered.

Claude Code cross-session messaging, which carries text between a user's sessions, can cut off a long reply chain. When a chain of replies grows long, delivery can stop, for example in a chain that includes a session beyond the current machine. To continue the exchange, Kenji types a prompt in one of the sessions in the chain.

Reaching cloud or other-machine sessions has its own conditions. The sending session must be connected to Remote Control, which needs a claude.ai sign-in; an API key, Amazon Bedrock, Claude Platform on AWS, Google Cloud's Agent Platform and Microsoft Foundry don't work for this. Messaging requires v2.1.224 or later on macOS, Linux and WSL 2, or v2.1.234 or later on native Windows.